**Q: Getting HTTP 400 from Claude Sonnet 5.6 as soon as I add `output_config.format`. My linter says the schema file is well-formed. Where should I look?**

Search the schema for keywords that don't belong to JSON Schema. On Claude Sonnet 5.6 and Claude Opus 5.6, a structured-outputs request that contains one returns a 400, even though the file is well-formed JSON. Two typical examples are OpenAPI's `nullable` and a custom key like `x-order`.

Delete custom keys from the schema you send, and rewrite `nullable` as `"type": ["string", "null"]`, or as `anyOf` with `{"type": "null"}` when the field uses `enum`, `const` or `allOf`. If the schema has no such keywords, check for citations: combining them with structured outputs also returns a 400.